**Q: I want to see how each test case scored and which prompt it used. Where does `/claude-api build-eval` put that detail?**

Open `report.html`. An eval built with this `claude-api` skill command comes with that file, and it is the place to look for individual cases, prompts and per-case scores.

The chat is kept short on purpose. In place of a case-by-case listing, you normally get a one-line headline and the path to `report.html`. The conversation may still single out one or two specific cases, but only when there is a reason for you to look at those first. For anything beyond that, such as going through every input your Claude app was run on and checking whether you agree with the grade each output received, use the report.